The tres-recon-gaps skill in the TRES Finance plugin for Claude Code derives four of the `createPlug` arguments when it makes a one-time plug for a reconciliation gap. The amount is the gap's absolute value, the direction depends on the gap's sign, the hash joins the asset ID, wallet ID and a millisecond timestamp, and the timestamp is the current time in ISO form:

```
amount:    Math.abs(gap)
direction: gap > 0 ? "INFLOW" : "OUTFLOW"
hash:      plug_<assetId>_<walletId>_<timestamp_ms>
timestamp: new Date().toISOString()
```